**`CLAUDE_CODE_MAX_CONCURRENT_SUBAGENTS`**

`CLAUDE_CODE_MAX_CONCURRENT_SUBAGENTS` is an environment variable that overrides Claude Code's cap on how many subagents run at the same time. Claude Code 2.1.217 introduced the cap with a default of 20. Anthropic's changelog gives the reason for it: "so one message can't fan out unbounded background agents." Without the variable, the default of 20 applies.